# Code Review: Fetching Content with the Anthropic Go SDK's Beta Methods

The change under review is meant to fetch three kinds of content: a file, a skill version and an eligibility list. Here `client` is the Anthropic Go SDK client and `ctx` is a `context.Context`.

```go
a, err := client.Beta.Files.GetMetadata(ctx, fileID, metaParams)
b, err := client.Beta.Skills.Versions.Download(ctx, skillID, versionParams)
c, err := client.Beta.UserProfiles.EligibilityLists.Get(ctx, eligibilityListID, listParams)
```

**Line 1.** `GetMetadata` calls GET /v1/files/{file_id} with `anthropic.BetaFileGetMetadataParams` and gives you `*anthropic.BetaFileMetadata`. The content comes from `Files.Download` with `anthropic.BetaFileDownloadParams`, which requests GET /v1/files/{file_id}/content.

**Line 2.** The method is right and the argument is wrong. `Versions.Download` wants the `version` string after `ctx`, followed by `anthropic.BetaSkillVersionDownloadParams`. Both values are strings, so the compiler accepts the mistake. `Versions.Get` and `Versions.Delete` follow the same rule, with `BetaSkillVersionGetParams` and `BetaSkillVersionDeleteParams`. They use GET and DELETE on /v1/skills/{skill_id}/versions/{version}, returning `*anthropic.BetaSkillVersion` and `*anthropic.BetaDeletedSkillVersion` respectively, while the download path adds /content.

**Line 3.** `EligibilityLists.Get` reads /v1/user_profiles/eligibility_lists/{eligibility_list_id} and returns `*anthropic.BetaEligibilityList`. Use `Download`, which requests the same path plus /content. The third GET method there, `List`, reads /v1/user_profiles/eligibility_lists and returns `*pagination.PageCursor[anthropic.BetaEligibilityList]`.

Suggested revision:

```go
fileResp, err := client.Beta.Files.Download(ctx, fileID, fileDownloadParams)
versionResp, err := client.Beta.Skills.Versions.Download(ctx, version, versionParams)
listResp, err := client.Beta.UserProfiles.EligibilityLists.Download(ctx, eligibilityListID, listDownloadParams)
```

All three `Download` methods return a raw `*http.Response` instead of a typed SDK object, so the calling code works with the response itself. Please also check `err` after each call.